**TreppMCP: A Connector for Commercial Real Estate Intelligence**

TreppMCP is a connector from Trepp that is listed on the Claude marketplace. Its purpose is to bring Trepp's data, analytics and market intelligence directly into AI workflows. The subject areas it names are CRE (commercial real estate), CMBS (commercial mortgage-backed securities), CRE CLO (collateralized loan obligations in commercial real estate) and Lending.

Trepp describes the connector as a single gateway to three layers: data, knowledge and analytics. In Trepp's account, this is the same intelligence that lenders, investors, servicers, rating agencies and regulators rely on.

The company's central claim concerns the basis of an answer. An AI that uses TreppMCP, Trepp says, does not approximate. It responds with "sourced, institutional-grade facts and reasoning," and these are grounded in datasets that Trepp independently sources and maintains.

The knowledge layer adds interpretation to those facts. It holds Trepp's research, market commentary and methodology, which Trepp calls "the context behind the numbers." Trepp gives two reasons for including this material. The first is that the AI can interpret data the way the market does. The second is that the AI can point back to Trepp's published perspective. Taken together, Trepp's claims cover both halves of a response: the figures come from datasets that Trepp maintains, and the reading of those figures can draw on what Trepp has published.